**Questions about CMEK key checks on claude.ai and in AWS CloudTrail**

These answers cover customer-managed encryption keys (CMEK), which an organization keeps in its own key management service and Anthropic checks before and after setup.

*Why do access-denied errors appear in CloudTrail when nothing seems broken?*
For an AWS KMS key on Claude Platform or Claude Enterprise, they can be a normal result of Anthropic's key check. A single check leaves four expected access-denied errors. Three actions trigger it: verifying the key, attaching it to a workspace, and viewing it on claude.ai.

*How can those entries be recognized?*
An expected entry matches all three of these values:

| Field | Value |
| --- | --- |
| `requestParameters.encryptionContext.associatedData` | `Y21lay12YWxpZGF0aW9u` |
| `userIdentity.accountId` | `915198916910` |
| `resources.ARN` | `arn:aws:kms:<REGION>:<AWS_ACCOUNT_ID>:key/<KEY_ID>` |

*Is the `associatedData` value enough for a filter?*
No. Any caller can set that value, so a filter that uses it alone could also hide events from someone else. Require the account ID and the key ARN as well.

*What does "The encryption key couldn’t be added." mean on claude.ai?*
The check on the key did not pass. The reasons are the same ones that make verification fail, and they depend on whether the key is in AWS KMS, Google Cloud KMS, or Azure Key Vault. On Azure Key Vault, for example, a new role assignment can take a few minutes to take effect.

*Do the key details have to be entered again for another try?*
They don't. Clicking **Add key** reopens the dialog box with the earlier details in place. Select the checkbox, click **Continue**, and finish with **Add**.